Before anything else, a customer reports whether any Claude model in its Google Cloud projects has data retention or data sharing switched on: if either one is on, Anthropic must hear about it first. The message goes to the customer's Anthropic account team, or to the Anthropic sales team when no account team exists. The same contact is how the customer obtains access and the setup guide for the beta feature Enterprise Frontier Safeguards (EFS) on Google Cloud's Agent Platform.